Running a C# console application as a Model Context Protocol (MCP) server over standard input/output (STDIO) comes down to one chain of calls on the host builder's services, placed between creating the builder and running the built app. With the C# MCP SDK, that chain is `AddMcpServer().WithStdioServerTransport().WithToolsFromAssembly()`. It lives in `Program.cs`, whose generated contents the weather quickstart replaces, and the builder comes from `Host.CreateEmptyApplicationBuilder(settings: null)`.

```csharp
using Microsoft.Extensions.DependencyInjection;
using Microsoft.Extensions.Hosting;
using ModelContextProtocol;

var builder = Host.CreateEmptyApplicationBuilder(settings: null);
builder.Services.AddMcpServer().WithStdioServerTransport().WithToolsFromAssembly();
var app = builder.Build();
await app.RunAsync();
```